To view the trace of a Claude Managed Agents session, a developer needs the session ID and the workspace that the API key belongs to. A key outside the Default workspace calls for its workspace ID in the path right after `/workspaces/`, while a key in the Default workspace uses the word `default`. With the ID from the created session filled in as a TypeScript template value, the Default-workspace address is `https://platform.claude.com/workspaces/default/agents/sessions/${session.id}`.